Encoding a command, splitting it, saving it to a file first or passing it through the environment can get past the guard that stops a person's Claude Code mod from executing the model's call early. So can changed quoting, an extra argument, an unlisted wrapper, other code-running MCP tools, path links and aliases, a settings path assembled in pieces, `$.http.fetch`, and a plugin's command hooks and MCP servers. These gaps are among the known limits that the README of the sec-default mod states, and it names `allowManagedModsOnly` as the control over a mod that means harm.